**`McpStatusResponse` (Python Agent SDK)**

`McpStatusResponse` is what `ClaudeSDKClient.get_mcp_status()` returns in the Python Agent SDK. It is a `TypedDict` with one key, `mcpServers`, whose value is a list of `McpServerStatus` entries. Each entry describes the status of an MCP server. The response itself is a wrapper dict and not the list.

```python
class McpStatusResponse(TypedDict):
    mcpServers: list[McpServerStatus]
```